**An 85% cost cut and three other keepers**

An 85% drop in cost, with latency and accuracy unchanged, is what prompt caching delivered on the eval of one example Claude API agent. That figure belongs to that agent's workload. Three more levers stayed on beside it: streaming plus on-screen feedback while the model thinks, a set of stops (turn cap, last-call message, timeout), and a fixed-field answer tool that carries structured responses. The Claude Cookbook's latency optimization guide, published November 2, 2026, groups these four as its clear wins because none of them forced a tradeoff.